**Third advisor call came back `max_uses_exceeded`. Can the executor just retry?**

*My Messages API tool definition is below. Two calls worked and the third errored.*

```json
{"type": "advisor_20260301", "name": "advisor", "model": "claude-opus-5-6", "max_uses": 2}
```

Retrying within that turn won't help. In Claude's advisor tool (beta, header `advisor-tool-2026-03-01`), this code means the turn has reached the `max_uses` cap you set, and every additional advisor call in the same turn gets the identical error. The executor, the model doing the work, carries on without more advice.

A turn can span several requests. Resuming after `pause_turn`, or sending a last message containing only `tool_result` blocks, continues the turn, and earlier advisor calls still count. One exception: when you resume with a resumption token (Resumable Messages, beta), the cap applies per request.